**Q: We're budgeting for coding agents. Claude Fable 5 costs more per token, so I assume JetBrains found that it always costs more to get a job done?**

That assumption doesn't match what JetBrains reported. In an interview published by Anthropic on August 13, 2026, CTO Vladislav Tankov agreed that Claude Fable 5 is more expensive per token, but said its cost per task is lower in some cases, particularly for more complicated, long-running work. His claim was limited to some cases and did not cover every task. JetBrains tracks this separately from quality: Tankov said the company keeps leaderboards for best quality, best cost per task and fastest model.